A recipe app moving to Claude Opus 5.6 displays every reply as an answer, and a tester asks how the screen should behave when the model declines. The app needs a reliable signal for that case.

Claude Opus 5.6 has safety classifiers that can decline a request. The Messages API response then carries `stop_reason: "refusal"`, so the app can branch on that field before it renders anything. In Python:

```python
response = client.messages.create(...)

if response.stop_reason == "refusal":
    # Handle refusal appropriately
    pass
```

To learn which kind of refusal occurred, read `stop_details.category`, which gives the refusal category. The Java and PHP SDKs spell the field `stopDetails.category`, while C# and Go use `StopDetails.Category`. Inside that branch, the app can show its own message or retry on another permitted model.